B2B (business-to-business) sellers who want to know a company's priorities, its buyers, recent signals about it, its tech stack, its deals and its hiring can get that account intelligence through a Claude plugin. The material is drawn from data proprietary to Draup, and the listing says it is available for any company. The plugin is called Draup for Sales, and its Claude marketplace page is claude.com/marketplace/plugins/draup-for-sales.